**"One batch dominates clusters" in scvi-tools**

"One batch dominates clusters" is an integration issue that the scvi-tools troubleshooting guide in Anthropic's Bio-Research plugin (anthropics/knowledge-work-plugins) attributes to unbalanced batch sizes or incomplete integration. Its fix starts by printing the batch distribution, then randomly subsamples each batch, without replacement, down to the size of the smallest one and joins the pieces with scanpy's `sc.concat`.

```python
print(adata.obs['batch'].value_counts())

balanced = []
min_size = adata.obs['batch'].value_counts().min()
for batch in adata.obs['batch'].unique():
    batch_data = adata[adata.obs['batch'] == batch]
    balanced.append(batch_data[np.random.choice(len(batch_data), min_size, replace=False)])
adata_balanced = sc.concat(balanced)
```